# Comparing the Stripe MCP Server's Tool Names by Pattern

The Stripe connector for Claude lists 11 tools, and sorting them by how they are named makes the set easier to remember. All of them belong to the Stripe Model Context Protocol (MCP) server, whose tools let AI agents interact with the Stripe API and search Stripe's knowledge base, documentation and support articles included.

| Naming pattern | Count | Tools |
|---|---|---|
| Begins with `stripe_api_` | 4 | `stripe_api_search`, `stripe_api_details`, `stripe_api_read`, `stripe_api_write` |
| Begins with `stripe_` but not `stripe_api_` | 2 | `stripe_implementation_planner`, `stripe_analytics` |
| Has `stripe` as its second word | 3 | `send_stripe_mcp_feedback`, `search_stripe_documentation`, `manage_stripe_accounts` |
| Does not contain `stripe` | 2 | `get_balance_summary`, `list_available_accounts_or_orgs` |

The largest group is the `stripe_api_` family, whose four members differ only in their last word: search, details, read or write. Together with the planner and analytics tools, they bring the number of names starting with `stripe_` to six.

The other five names start with a verb: send, search, manage, get and list. Two tools carry the word "search," namely `stripe_api_search` and `search_stripe_documentation`, and only the first has the `stripe_api_` prefix. Two carry the word "accounts," namely `list_available_accounts_or_orgs` and `manage_stripe_accounts`. Four plus two plus three plus two accounts for all 11 tools on the Stripe listing.